**A tour through four later stops in the Claude Agent SDK foundations sequence**

The foundations sequence in `claude_agent_sdk`, part of Anthropic's Claude Cookbooks repository, is a numbered series of notebooks. Four of the later ones are described here in order.

**Recipe 04: Migrating from the OpenAI Agents SDK.** An expense-approval agent is ported to the Claude Agent SDK while both SDKs run live. Readers see the Claude equivalents of `@function_tool`, guardrails and `Runner.run`, along with custom tools, input/output guardrails, multi-turn sessions and durable resume.

**Recipe 05: Building a Session Browser.** The goal is the conversation-history sidebar of an agent product, built by reading the SDK's on-disk session transcripts instead of writing a parser. Session lists are paginated and carry branch, title and last-modified metadata. Sessions can be renamed, tagged and filtered, replayed without spawning the agent, or forked at any point and resumed as a live `query()` call.

**Recipe 07: Hosting Your Agent.** This notebook (`07_Hosting_the_agent.ipynb`, companion code in `hosting/`) returns to the research agent from recipe 00 and deploys it three ways. It runs on Docker locally or on a single VM for the dev loop and internal tools, on Modal as managed serverless with a URL and scale-to-zero, and on Kubernetes as a multi-tenant deployment in your own cluster. Every tier uses the same agent code, image and HTTP surface.

**Recipe 08: Orchestrate Subagents at Scale with Dynamic Workflows.** For work larger than one context window can coordinate, the recipe has Claude write a JavaScript orchestration script that a runtime executes across parallel subagents in the background. Subagents and workflows are compared by whether the model's context or a deterministic script holds the plan.